# Design Note: How the MCP Progressive Disclosure Working Group Measures Progress and When It Ends

The Progressive Disclosure Working Group (WG) investigates how Model Context Protocol (MCP) primitives (Tools, Resources, Prompts, Tasks) could be organized beyond flat lists. It began with a charter dated 2026-06-18 as the Primitive Grouping Interest Group, and it took its present name and Working Group status on 2026-09-21.

**Success on three horizons.** The criteria move from understanding toward interoperability:

- *Short-term:* documented consensus on requirements, together with an evaluation of existing approaches.
- *Medium-term:* a clear recommendation among a convention, a protocol extension, or both.
- *Long-term:* a grouping convention that is interoperable across MCP servers and clients.

**A related agenda item.** The proposed "MCP Grouping Convention v0.1" would describe grouping of primitives as a documented pattern and would not be a spec. No champion has been named for it.

**Exit conditions.** The current status is Active Exploration, and three retirement criteria are defined. One reflects completion: the problem space is resolved because conventions are established or other WGs have absorbed the work. Another is practical: too little participation to maintain momentum. The last is a negative finding, namely community consensus that grouping doesn't belong in MCP protocol scope. Only the first of these describes the problem as solved, so the group could retire without an interoperable convention in place.